Workspaces assigned to a program in the Claude Console can lose access when too many members are counted toward the organization's grant from Anthropic. Access stays off until the count drops back under the limit, so the organization lowers the number of counted members and checks once more. The cause is the seat cap that certain programs carry, and the condition is a grant being over its seat limit.